**Q: Doing a last sweep of the scripts in my Claude Agent Skill. Is there anything I should search for and remove outright?**

Two things have no place in a Skill's code and scripts.

The first is "voodoo constants," meaning values that appear with no justification. If a script sets a number and nothing explains why that number was chosen, add the reason. Every value should be justified.

The second is Windows-style paths. Claude navigates the Skill directory like a filesystem, and all paths should use forward slashes rather than backslashes:

```bash
python scripts/fill_form.py input.pdf fields.json output.pdf
```

The same applies to file references, so write `reference/guide.md` and never `reference\guide.md`. Searching for backslashes in paths and for unexplained literal values covers both checks.